**How to see which level decides `enabled` and `environment_id` for Claude Tag in Slack**

This procedure uses the `anthropic_beta_claude_tag_slack_workspaces` data source of the Anthropic Terraform provider, which is in public beta and may have breaking changes.

1. Read the workspaces with `include_inherited` set to `true`. The `settings` attribute then holds what applies once the organization's Slack defaults are taken into account, and every member of `sources` names the level a value comes from.

```hcl
data "anthropic_beta_claude_tag_slack_workspaces" "all" {
  include_inherited = true
}

output "levels" {
  value = {
    for w in data.anthropic_beta_claude_tag_slack_workspaces.all.items :
    w.id => {
      enabled        = w.sources.enabled
      environment_id = w.sources.environment_id
    }
  }
}
```

2. Look at the level attributes. Both `enabled` and `environment_id` under `sources` expose the same six, all read-only: `default`, `slack_channel`, `slack_default`, `slack_grid_channel`, `slack_parent_channel` and `slack_workspace`.

3. Expect nothing inside `default` or `slack_default`. Under either setting, the nested schemas of these two levels list no attributes, so they have no identifier to read.

4. For the workspace level, read `sources.enabled.slack_workspace.slack_workspace_id`. This string begins with `slws_`, the same prefix as the item's `id`. Slack's identifier for the workspace is a different value, begins with `T`, and is found in the item's `slack.workspace_id`.

5. For the channel level, read `slack_channel.slack_channel_id` under `sources.enabled` or `sources.environment_id`. It is a string holding the channel's identifier, and its prefix is `slch_`.